**Q: I need to search a codebase for defects, and it's far too big for one context window. Would farming parts out to cheaper Claude models pay off?**

This is a case where delegation came out ahead. In the orchestrator strategy, one model hands subtasks to subagents, which you can configure with multiagent orchestration in Claude Managed Agents. On work larger than one context window, Anthropic measured subagents on the next model down, up to 25 at a time. The setup cost about a third less than the orchestrator's model alone at its default effort, with no measurable quality loss on that work. The pairing behind that figure was Claude Opus 5.5 with Claude Sonnet 5.5 subagents.

Don't carry the result over to routine work. There, measure accuracy and cost first.